Claude Models on Google Cloud (Anthropic managed) has its own troubleshooting steps, separate from the credential fixes for Google Cloud's Agent Platform. Before acting on a `Google Cloud credentials expired or invalid` message in Claude Code, check which set applies to you. The deciding factor is one environment variable: if you set `CLAUDE_CODE_USE_ANTHROPIC_GOOGLE_CLOUD`, use the Anthropic managed steps in place of the application default, gateway token and key file fixes.